A theater's box-office assistant runs in two places. The live site has to keep the seating instructions approved on opening night, while the rehearsal copy should follow every edit.

One custom Agent Skill (an uploaded folder of instructions) on the Claude API serves both through the `version` field of its `container["skills"]` entry. An auto-generated ID such as `skver_01AbCdEfGhIjKlMnOpQrStUv` selects that exact version. In Python it is `new_version.id`, where `new_version` is the result of `client.skills.versions.create`. The value `"latest"` always selects the most recent version.

```python
live = {
    "type": "custom",
    "skill_id": "skill_01AbCdEfGhIjKlMnOpQrStUv",
    "version": "skver_01AbCdEfGhIjKlMnOpQrStUv",
}
rehearsal = {
    "type": "custom",
    "skill_id": "skill_01AbCdEfGhIjKlMnOpQrStUv",
    "version": "latest",
}
```

With `"latest"`, or with `version` omitted, an upload by anyone in the workspace changes what runs immediately, which is why the live site pins an ID.